**Turning `sshHostProgramsPreinstalled` off**

`sshHostProgramsPreinstalled` is switched off by setting it to `false` and having users quit and reopen Claude Desktop. From then on, Claude Desktop puts the remote server and Claude Code in home directories on SSH hosts again, which means it can't use hosts that don't run programs from there. If device updates were held only because of this key, release them. The change interrupts running work, so tell users first and choose a time when hosts are idle.